An agency works with clients in Slack channels that include guests, and in Slack Connect channels. The agency's Owner set up an access bundle in Claude Tag settings, holding the credentials Claude Tag needs for the team's tools, but it applied only in member-only channels, and client projects happen elsewhere.

The Claude Code 2.1.275 release of September 17, 2026 added attach conditions for access bundles in Claude Tag settings. Through them, an Owner can let a bundle also apply in channels with guests or in Slack Connect channels, beyond member-only ones.

The choice belongs to the Owner role. For the agency, that means the Owner opens the bundle in Claude Tag settings and uses its attach conditions to allow the kinds of channel where client work takes place.